**I assumed the Managed Agents security check reads only the agent config. Would it print a secret key sitting in my project folder?**

It reads more than the config, but it won't list the key. `/claude-api managed-agents-secure`, in the `claude-api` skill bundled with Claude Code, first fetches the guide "Secure your Managed Agents deployment". It then reads the agent, the agent's recent sessions and scheduled deployments, and the environments and vaults those use. By default it also searches files in the current folder for text resembling a secret key, and it lists only the names of files that match. Ask it not to search, and it skips that part. Claude Managed Agents is in beta, and the check changes nothing.